No new tools join a session mid-run when Claude Managed Agents (beta) reaches an internal MCP server through a self-hosted sandbox. The worker acts as the MCP client and asks the server for its tools just once, when the worker process starts. The model calls the tools that were declared on the agent as `custom` entries. This design is called declared tools, as opposed to tools discovered at runtime, and it applies to MCP servers wrapped as custom tools, which are tools that your own code runs.